**Linked from the wrong organization**

A developer at a fitness-coaching company belongs to two Anthropic organizations. He linked the company's AWS account while signed in to the wrong one, and now he is searching for a button to detach it so that he can redo the link.

He can't do either himself. In Anthropic's Verification Portal, a linked cloud account can't be unlinked or moved to another organization by the customer. For both, you contact your Anthropic account team or Anthropic support. Revoking the verification access in AWS won't help, because the account stays linked when that access is removed.

He asks his account team to move the AWS account to the right organization. Before linking the next account, he checks the current organization's name at the bottom of the portal's sidebar, where clicking it lets him select another.